**Decision guide: which call changes a Claude Enterprise member's spend limit?**

A Claude Enterprise administrator who wants to change what a member may spend has four routes. Three go through the Spend Limits API, which is offered to Claude Enterprise organizations and not to Claude Console organizations, and whose write calls need an Enterprise Admin API key with `write:spend_limits`. Two terms matter: an *override* is a limit attached to one member, and an *increase request* is a member's ask for a higher limit.

**The member has a pending increase request that you accept.** Call `POST /v1/organizations/spend_limit_increase_requests/{id}/approve` with the new cap. That single call resolves the request and writes the override.

**You want a new cap and nothing is pending.** Call `POST /v1/organizations/spend_limits`. It writes the override and does no more, so any request that does happen to be pending is left exactly as it was.

**The member should go back to the shared defaults.** Delete the override with `DELETE /v1/organizations/spend_limits/{spend_limit_id}`. The member then inherits from the hierarchy, meaning their group, seat-tier, or organization default. Check that a default exists first, because a member with no default at any level becomes unlimited.

**You want to change the default for a group, a seat tier, or the whole organization.** The API cannot do this, since per-user overrides are the only thing it writes. Configure those defaults in claude.ai Organization settings.